**Reading a cost-quality frontier for a Claude API agent**

An agent built on the Claude API can run under many combinations of model, effort and caching, and each one has a cost and a level of quality. The Claude Cookbook notebook "Cost Optimization on the Claude API," published on August 9, 2026, compares such combinations on a Pareto frontier chart. Its example agent adjudicates claims and is scored on an eval of ten claims.

Each point on the chart is one configuration. The horizontal axis, drawn on a log scale, gives its cost per 10k tasks, and the vertical axis gives its mean pass count across trials. The frontier is a staircase that traces the best pass rate available at or below any given cost. A point that falls in the shaded "dominated" region costs more than some frontier point and scores no higher than it.

In the notebook's sweep over Opus, Sonnet and Haiku and over the effort levels tried for Opus and Sonnet, the Pareto-optimal choice was the notebook's Sonnet model at medium effort with prompt caching, labeled `sonnet · medium · cached`. It passed 10/10 claims in both of its trials, at $500 and $494 per 10k tasks.

That configuration then becomes the base for a second round. The notebook takes the remaining levers (prompt caching, input token management, agent-loop efficiency and output token management), adds them to the frontier configuration, and reruns the eval to see how cost and pass rate move. Rows for the advisor and subagent-routing setups are carried over from its earlier model-selection measurements without a rerun.

Each lever in this second round is measured in isolation, which keeps the experiment simple but leaves interactions unmeasured. A true multivariate sweep would test every combination, in case two particular levers compound one another.